**What can I slice Claude API usage data by?**

*New to this. My manager wants usage per team and per model, and maybe other cuts later. What are my options on the usage report?*

The `/v1/organizations/usage_report/messages` endpoint of the legacy Usage and Cost API, supported for Claude Console organizations, offers seven dimensions:

- API key
- workspace
- model
- service tier
- context window
- data residency
- speed (standard versus fast mode)

Each one works in two ways. Filtering narrows the report to matching usage, and grouping breaks the results out along that dimension. If each team has its own workspace, grouping by workspace and model answers your manager's question. For a new integration, use the beta Usage and Cost Analytics API, which has more grouping and filtering dimensions.